# Exercises: customer-managed keys and Access Transparency

Access Transparency records views of an organization's covered content by Anthropic personnel. Attaching a customer-managed encryption key (CMEK) can turn it on. Work out each answer before reading it.

**1.** An organization has Enterprise Data Controls, and its Compliance API is off. Is it ready to attach a key?

*Answer:* No. Enterprise Data Controls, like Enterprise Frontier Safeguards, includes Anthropic's approval for Access Transparency, but the Compliance API must be on too. Lacking either prerequisite, Anthropic can refuse the key.

**2.** An organization without those products got the approval through its Anthropic account representative. Is Access Transparency now on?

*Answer:* No. Approval alone turns nothing on.

**3.** A company on Claude Models on Google Cloud (Anthropic managed), which offers no Enterprise Frontier Safeguards to customers, attaches a key to one of four workspaces. What changes?

*Answer:* Access Transparency turns on for that workspace only, as it would on Claude Platform or Claude Platform on AWS.

**4.** An organization on Claude Platform carries traffic for customers to whom the company offers Enterprise Frontier Safeguards. Which rule governs?

*Answer:* The Enterprise Frontier Safeguards rule, since the first fitting case wins. A key doesn't turn on Access Transparency for that whole organization; it turns on workspace by workspace.

**5.** A Claude Enterprise organization that fits no earlier case attaches a key. Are its claude.ai content and a sibling organization covered?

*Answer:* Neither is. Access Transparency turns on across that organization, excluding content in claude.ai, and other organizations under the same parent are unaffected.